A corporate trainer is drafting an AI course for colleagues who range from complete beginners to people ready to build tools, and she needs a way to divide the material into levels.

The Claude pilot at Advantage Solutions, a North American retail solutions provider, used three. According to Anthropic's case study, the AI transformation firm Tenex helped design the curriculum for the 150-person pilot. The 101 level was an orientation on chat. The 201 module covered Claude Cowork for multi-source workflows; Cowork gives Claude access to local files and lets it complete tasks autonomously. The 301 module covered Claude Code, which a member of the retail merchandising team used to build a store-routing model. Chief AI Officer Bethany Miles, explaining the company's approach to AI fluency, said, "We needed to meet people where they were in their AI learning journey."